**Reporting a crashed background job correctly**

If a job behind an async tool call crashes, the application tells Claude with a tool result whose content is non-empty text describing the error. Blank or non-text content isn't permitted for it. In the Claude API, that result is a `tool_result` block marked either `status: "failed"` or `is_error: true`, which mean the same thing. Setting both for emphasis breaks a rule: no `tool_result` block can include the two fields together, whichever values they hold.